A freelance developer maintains an app for a client and has hit a snag: a reservation for a request is being held, and he can't tell why. In the same week the client has asked him to cap the app's spending, and he would like to replay a session of a tool server running on his laptop.

The RelayOrb plugin in the Claude marketplace includes a component named relayorb that is meant for this kind of work. According to the listing, it serves four purposes: setting up RelayOrb model routes, configuring app rates and spending limits, diagnosing held reservations, and recording or replaying a local stdio MCP server. His stuck reservation falls under diagnosis, the client's cap under spending limits, and the laptop session under record and replay, provided the server is a local stdio one. He gets relayorb by adding the RelayOrb plugin to Claude.